**Q: I've used the Small Business plugin for a while. When someone needs both tax-season-organizer modes, the 1099 work comes before the estimate, correct?**

Correct. Anthropic's tax-season-organizer skill recognizes a combined case, where a user asks for something like a "year-end summary" and needs both the quarterly estimated tax calculation and year-end 1099 prep. It instructs Claude to do the 1099 prep first, on the grounds that it drives the most action items; that mode yields the 1099-NEC candidate list and the list of contractors with missing W-9s. The quarterly estimate is run last.